**Removing the wait tool from `tools`**

The wait tool, always named `wait`, is part of async tools in the Claude Messages API. Some error fixes call for removing it from `tools` once the conversation's async calls have become ordinary calls with one final result each. In that case, also remove any `tool_addition` or `tool_removal` block that refers to the wait tool. Earlier wait calls and their results can stay in `messages`.